**How many CAs can one Claude Enterprise MCP tunnel hold? Asking because I'm about to repeat the "Your own server certificate" steps.**

A tunnel has two places for certificate authorities (CAs), and every new CA occupies one of them. For that reason, if you already made a CA for the "Your own server certificate" option and it's active on the tunnel, reuse its `ca.crt`.

Reuse removes two of the five steps: creating the CA and adding it to the tunnel. The other three remain. Issue `tls.crt` and `tls.key` directly from that CA, check the server certificate and continue only if it passes, then give the certificate to the proxy through the `tunnel-tls` Secret.